A product manager dislikes answering the same question twice. She wants to adjust an already-configured plugin's standup skill and wonders whether explaining her team's habits up front will save time.

It will, under Phase 0 ("Gather User Intent") of the cowork-plugin-customizer skill in Anthropic's knowledge-work-plugins repository. This phase applies to scoped customization (one specific part) and general customization (broad changes), not to generic plugin setup of a template.

If she includes free-form context, like the skill's example "customize the standup skill — we do async standups in #eng-updates every morning", Claude is told to record it, use it to pre-fill answers in Phase 3, where todo items are completed, and skip questions she has already answered. If she gives none, Claude asks a single short, open-ended question through AskUserQuestion, tailored to her request, such as "What changes do you have in mind for the brief skill?"